**Q: The audit log shows no logins after my Claude Enterprise sign-out call. Does that prove nothing slipped through?**

Not entirely. A sign-in that had already begun can complete during the beta Admin API request `POST /v1/organizations/users/{user_id}/sign_out`, or as much as 5 minutes after it. Check the audit log export or the Activity Feed, and send the request again if either shows a later sign-in.

The blind spot is apps. Sign-ins to apps such as Claude Code aren't recorded in either place, so a clean log says nothing about them. If the person was signing in to one, wait 5 minutes and repeat the request. A repeat is safe and returns 200 even when nothing remains to end.